**Hex codes for the Golden Hour theme in theme-factory?**

Four colors make up the Golden Hour palette in the theme-factory skill of Anthropic's anthropics/skills GitHub repository:

- Mustard Yellow: `#f4a900`
- Terracotta: `#c1666b`
- Warm Beige: `#d4b896`
- Chocolate Brown: `#4a403a`

They are listed in `skills/theme-factory/themes/golden-hour.md`, and each one comes with a role. Mustard Yellow is the bold primary accent, while Terracotta serves as the warm secondary color. Warm Beige covers neutral backgrounds, and Chocolate Brown is for dark text and anchors. The theme file describes the set as a rich and warm autumnal palette.